**`localhost` addresses in Claude Code**

A `localhost` address such as `http://localhost:3000/mcp` points to an MCP server running on your own machine. An MCP server is a program that gives Claude tools it can call. Claude Code, Anthropic's command-line coding tool, can connect to that address because it runs on the same machine as the server:

```bash
claude mcp add --transport http quickstart http://localhost:3000/mcp
```

This works only for the local pairing. A `localhost` address isn't reachable from claude.ai, the Claude desktop and mobile apps, or Cowork when the server is added there as a connector by URL.